A karaoke app's pitch-detection rewrite has not been merged yet, and the developer has been ending every message with "remember to switch to the right branch first." The choice belongs in the request that starts the session. Claude Managed Agents (beta header `managed-agents-2026-04-01`) mounts a GitHub repo through a `github_repository` entry in the `resources` array of `POST https://api.anthropic.com/v1/sessions`. Inside that entry, `checkout` picks the branch. It is an object with two fields, `"type": "branch"` and the branch's `name`, and not a bare string. In the raw HTTP fragment below, the developer replaces `feature-branch` with the name of the rewrite branch:

```json
"resources": [
  {
    "type": "github_repository",
    "url": "https://github.com/owner/repo",
    "mount_path": "/workspace/repo",
    "authorization_token": "ghp_...",
    "checkout": { "type": "branch", "name": "feature-branch" }
  }
]
```